**`api_key_id` in Revoke API Key**

`api_key_id` is the only path parameter of the Claude API's Revoke API Key endpoint. It is a string holding the ID of the API key to revoke, for example `apikey_01BcDeFgHjKmNpQrStUvWxYz`. The value replaces the placeholder in `/v1/organizations/api_keys/{api_key_id}/revoke`. Revoking can't be undone, so the ID placed here names a key that will be turned off for good.

```
POST /v1/organizations/api_keys/apikey_01BcDeFgHjKmNpQrStUvWxYz/revoke
```